Mei, an IT administrator at a publishing house, copied a working request from a friend at another company. It lists the organization's notification URLs through the Claude API. The path is `GET /v1/organizations/webhooks`, the header `anthropic-beta: webhooks-2026-10-07` is spelled correctly, and she swapped in her own API key. Her friend gets a list, and Mei gets `404`.

The difference can be the organization rather than the request. Organization webhook endpoints, a beta feature for endpoints that belong to the organization instead of a workspace, are switched on by Anthropic one organization at a time. Until that has happened for Mei's organization, her calls come back as `404` even though the beta header is present. A `404` from this path therefore has two known causes to check: a missing `webhooks-2026-10-07` header, or an organization for which the feature is not yet on.